The word "Blocked" on a collapsed step in a Cowork task means that Auto mode stopped that step. For a file or agent step, opening it reveals the reason, and a count of such steps appears in the line above their group. Cowork's display of Auto mode stops gained these details in Claude Desktop v6.28899.2, which was released on 2026-11-19.